**Giving a new teammate the whole toolkit in Claude Cowork**

Quarterly reports, investment memos, financial models and variance analyses are recurring jobs for a finance team, but they are not stages of one sequence. Claude Cowork can still deliver the skills for all of them in a single install, which equips a new colleague with everything the team reaches for most. This is the plugin shape that bundles a team's most-used, independent skills.